Six settings levels can be named as the origin of whether Claude is on in Slack, and the same six apply to the environment that Claude's sessions run in. They are `default`, `slack_channel`, `slack_default`, `slack_grid_channel`, `slack_parent_channel` and `slack_workspace`. The Anthropic Terraform provider exposes them as read-only members in two places within its `anthropic_beta_claude_tag_slack_workspace` data source: under `sources.enabled` for the on/off setting, and under `sources.environment_id` for the environment setting.